**I've always opened emails with "sorry for the slow reply" to be polite. Shouldn't the drafts do that too?**

Not by default. The inbox-manager skill in Anthropic's Small Business plugin tells Claude to apologize for a delay only when the owner is genuinely late. Its reasoning is that a reflexive apology in every reply trains customers to expect slowness. The skill's own example of a voice-profile update shows an owner, Ray, cutting "Sorry for the slow reply" from routine answers with the comment "I wasn't slow, don't say I was."